A team moving a workload from the Messages API to Claude Managed Agents can't count on SDK-level refusal retries coming along. On the Messages API, the SDK could resend a refused request to backup models by itself. In Managed Agents, a refused turn needs its own handling, as the Refusals and fallback page describes. The reason is a scope limit: the SDK retry, known as client-side fallback (beta), is available only on the Messages API.